`CLAUDE_CODE_EVEN_MORE_DANGEROUSLY_SKIP_PERMISSIONS` comes with a startup notice: Claude Code (v2.1.311 or later) prints a line that says whether the variable, which removes the prompt for `rm` and `rmdir` on critical paths in `bypassPermissions` mode, is working. In a `-p` run the line goes to stderr. An Agent SDK app has to pass the `stderr` option to read it. The variable lets destructive deletes run unasked, so set it only in an isolated environment whose contents you can afford to lose.